While testing a help desk assistant for a university library, a developer makes the catalog search return a link to a resource rather than its contents. The search is a tool on a Model Context Protocol (MCP) server. The test expects an `UnsupportedMCPValueError`, but none arrives.

This is how the Anthropic TypeScript SDK is meant to work. The tools were converted with the beta helper `mcpTools()` and run by `anthropic.beta.messages.toolRunner()`:

```typescript
const { tools } = await mcpClient.listTools();
const finalMessage = await anthropic.beta.messages.toolRunner({
  model: "claude-opus-5-6",
  max_tokens: 1024,
  messages: [{ role: "user", content: "Find the 1998 campus map" }],
  tools: mcpTools(tools, mcpClient)
});
```

When such a tool returns a value the Claude API doesn't support, a resource link or an unsupported MIME type for instance, `toolRunner()` sends Claude a tool result marked `is_error: true` in place of throwing. The exception belongs to two other helpers: `mcpMessages()` and `mcpResourceToContent()` do throw `UnsupportedMCPValueError` for those values.